**Q: How does a client find out which authorization server my protected MCP server uses?**

Through OAuth 2.0 Protected Resource Metadata (RFC 9728). Under the Model Context Protocol (MCP) authorization specification, version 2026-07-28, which covers HTTP-based transports, MCP servers MUST implement it, and it is how they advertise their associated authorization servers, the services that issue access tokens. MCP clients MUST use it for authorization server discovery. Here is an example 401 response whose `resource_metadata` parameter points to the server's metadata:

```http
HTTP/1.1 401 Unauthorized
WWW-Authenticate: Bearer resource_metadata="https://mcp.example.com/.well-known/oauth-protected-resource",
                         scope="files:read"
```

The `scope` parameter in that header tells the client which scopes are required to access the resource.